The security considerations for Claude's browser use tool should be reviewed before an application is deployed. Browser use lets Claude read and act on live webpages in a browser that the application runs, and that has two consequences. Everything a page supplies counts as untrusted input. The actions Claude takes, such as clicks in the browser, can also have real effects.